**Checklist: limits and warnings on Google Drive per-file calls**

Many Google Drive API v3 endpoints act on one file through the path `/files/{fileId}`. The google-drive-api skill, part of the google-drive plugin in the anthropics/claude-tag-plugins repository, attaches conditions to several of them. Check these points before sending a call.

- **Reading returns metadata unless told otherwise.** `GET /files/{fileId}` describes the file and takes `fields`, `supportsAllDrives` and `acknowledgeAbuse`. The binary content arrives only when `?alt=media` is added.

- **Export needs a target and has a ceiling.** `GET /files/{fileId}/export` turns a Google Workspace file into another format. Confirm that `mimeType` is present, since the param is required, and remember the 10 MB maximum.

- **Watching needs a public address.** `POST /files/{fileId}/watch` sets up a push channel for the file's changes, and it depends on a publicly reachable webhook.

- **Labels have their own endpoint.** To see which labels are applied to a file, call `GET /files/{fileId}/listLabels`.

- **Deleting skips the trash.** `DELETE /files/{fileId}` is permanent. The skill's reference recommends moving the file to the trash with a metadata update instead:

```
PATCH /files/{fileId}

{"trashed": true}
```

- **One similar-looking path affects the whole trash.** `DELETE /files/trash` empties the user's trash rather than acting on a single file.